Five ski resorts share a morning snow-report writer. Before changing its instructions for everyone, the developer wants one resort to try the update, and his workaround is to maintain a duplicate agent named "test".

The duplicate is unnecessary in Claude Managed Agents (beta), where agents are versioned resources. When creating a session (an agent instance within an environment), he can pass a pinned-version object: `type` set to `"agent"`, plus `id` and `version`. That form controls exactly which version runs and lets new versions be rolled out in stages, independently. The agent ID string is the wrong choice for the four waiting resorts, since it uses the latest version. In Python:

```python
version = 2 if resort == "pilot" else 1
session = client.beta.sessions.create(
    agent={"type": "agent", "id": agent.id, "version": version},
    environment_id=environment.id,
)
```

Moving another resort to version 2 means changing the number passed for its sessions.